A verified organization is moving its phishing-email analyzer from Microsoft Foundry to Amazon Bedrock. The engineer copied the configuration file across unchanged, and the model string is the one line she has not checked.

That line has to change. Claude Mythos 5.2 goes by `claude-mythos-5-2` on the Claude API, on Microsoft Foundry and on both the Google managed and the Anthropic managed versions of Claude Models on Google Cloud. Amazon Bedrock (bedrock-runtime) is the exception and uses `global.anthropic.claude-mythos-5-2`. A small Python lookup in the application keeps the choice in one place:

```python
MYTHOS_ID = {
    "claude_api": "claude-mythos-5-2",
    "foundry": "claude-mythos-5-2",
    "google_cloud_google_managed": "claude-mythos-5-2",
    "google_cloud_anthropic_managed": "claude-mythos-5-2",
    "bedrock_runtime": "global.anthropic.claude-mythos-5-2",
}
```

Claude Mythos 5.2 remains available only to organizations verified through Anthropic's verification programs.